**After the initial run, how often does risk detection check?**

*Our first check just finished on self-hosted Claude Managed Agents. What happens next, weekly? And does it start over from scratch?*

Daily, and it does not start over. Following the first check, which reviews sessions from the last 28 days, risk detection moves to a daily check. Each daily check reviews the sessions that were created since the last check, plus existing sessions that changed since then. For example, if your agents start 40 sessions after Monday's check and 5 older sessions change, those 45 sessions are what Tuesday's check picks up. Each review calls Claude Haiku 5.5 through your server's inference provider, which bills for the calls, and checks stop at a daily spend limit of $2,000 USD at list prices.